# Troubleshooting guide: an AgentCore session that ends too soon

This guide applies to Anthropic's archived `riv2025-long-horizon-coding-agent-demo`, an agent that builds applications from GitHub issues on AWS Bedrock AgentCore. It follows the project's LEARNINGS.md.

**If the only symptom is a stream warning, no action is needed.** The streaming response parser in `invoke_agent.py` threw this message when calling `invoke_agent_runtime`:

```
Warning: Error processing response stream: a bytes-like object is required, not 'str'
```

LEARNINGS.md traces it to a bytes vs. str mismatch in the boto3 streaming event handler. The session still starts: the call returns HTTP 200 and the container runs asynchronously.

**To judge whether work happened, look at GitHub.** `bedrock_entrypoint.py` posts an issue comment at the start of a session and another at completion. A post-commit hook and a periodic push loop push commits to the `agent-runtime` branch.

**If the session exited in under 30 seconds with the `agent-complete` label and no commits, check these in order:**

1. Run `make get-runtime` and confirm that `AWS_REGION` is correct in the runtime environment.
2. Confirm that the GitHub token exists in Secrets Manager in the correct region.
3. Confirm that `PROJECT_ROOT=/app` is set, so the prompts can be found.
4. Look for a stale `agent_state.json` on EFS, the file system that persists across container restarts, and delete it manually if needed.
5. Read the CloudWatch log group `/aws/bedrock-agentcore/runtimes/<RUNTIME_ID>-DEFAULT`, where `<RUNTIME_ID>` is the AgentCore runtime ID.

**If step 5 shows no logs, check the logging setup.** CloudWatch Logs need both the `logs:*` IAM permissions and the `-DEFAULT` suffix in the OTEL (OpenTelemetry) config. The heartbeat in CloudWatch Metrics has its own requirement, `cloudwatch:PutMetricData` in the CDK policy.